On Claude Sonnet 5.6, a mid-conversation system message (a `role: "system"` entry in the Messages API `messages` array) can affect calculations depending on where it sits. When a question asks for only a calculation's result, a system message with instructions or reference text right after the question can lead to a wrong answer. Put that text ahead of the question within the same user message instead:

```json
{
  "role": "user",
  "content": "Round to two decimal places.\n\nWhat is 1847 divided by 23? Give only the result."
}
```